To get a customized Claude Office add-in to users, an admin uploads its `manifest.xml` file as a custom app. The sequence runs **Upload custom apps**, then App type **Office Add-in**, then **Upload manifest file (.xml) from device** with `manifest.xml` selected. After deciding on assignment at the Users screen, the admin clicks **Accept permissions** and **Finish deployment**. All of this happens in the Microsoft 365 Admin Center at `https://admin.cloud.microsoft/?#/Settings/IntegratedApps`, and the `/claude-for-msft-365-install:setup` wizard has Claude walk the admin through these screens as its deploy step.